A teacher who wants to go from an idea to an interactive student activity, standards-aligned material or another teaching resource while working in Claude can find a connector for that purpose in the Claude marketplace on claude.com. Its name is Brisk Teaching. The marketplace entry describes it with the words "The Brisk Teaching connector brings your classroom toolkit into Claude."